**Decision guide: joining Claude API spans to your Java traces**

Your Java application already has OpenTelemetry traces, made of spans that each record one operation, and you want Claude API spans to attach to them. The method depends on how requests are sent.

**Requests go through the Anthropic Java SDK.** Make the SDK call from within a span of your own. The resulting hierarchy places your span outermost, the SDK span beneath it, and the API span beneath that.

```java
Span span = tracer.spanBuilder("summarize_issues").startSpan();
try (Scope scope = span.makeCurrent()) {
    // SDK call goes here
} finally {
    span.end();
}
```

The `tracer` variable is your application's tracer. The scope keeps the span active during the call, and the `finally` block ends it.

**Requests go out as raw HTTP or through another client.** With no Anthropic SDK in the path, you put the trace context into the request headers yourself. Trace context is the information that identifies the active span, and the W3C propagator writes it:

```java
W3CTraceContextPropagator.getInstance().inject(Context.current(), requestBuilder, HttpRequest.Builder::header);
```

The three arguments are the current context, the request builder that receives the headers, and the setter used to add each header. Run this line while the span you want as the parent is active, since `Context.current()` supplies the context being injected, and do it before the request is built and sent.